Maribel runs platform engineering at a logistics firm, and her teams want Claude to work with several internal tool servers and a handful of databases. She would rather not manage a separate connection for each one and is looking for a single controlled route. One option in the Claude marketplace is the plugin listed as "Secure AI Agents," whose full name is Idira Secure AI Agents, made by Palo Alto Networks. Its tagline is "Secure AI agent access with identity-first controls." According to the listing, the plugin connects Claude to any MCP server and database through one governed path, called the Idira Identity Broker. For Maribel, that means Claude would reach her tool servers and databases by going through the broker. The marketplace page offers an "Add to Claude" link for the plugin.